What happens if your input fits in the context window, but input tokens and `max_tokens` together do not? For Claude 4.5 models and newer, the Claude API lets the request through and starts generating. The limit matters only if generation actually reaches it. In that event generation stops, and the response carries `stop_reason: "model_context_window_exceeded"`. Earlier models return a validation error instead, unless you opt in with the `model-context-window-exceeded-2025-08-26` beta header.